A moving company's quoting tool is supposed to text the sales rep when its agent finishes estimating a house move and needs an answer. The browser view turns green on time, but the text never goes out. The developer copied the event name from the live view's code into the webhook receiver.

Claude Managed Agents, a beta feature, reports an idle session under two spellings. A client reading the session event stream matches `session.status_idle`, the event that says the agent finished its current task and is waiting for input. A webhook subscriber has to match `session.status_idled`, with a final "d". Webhook event types have their own list, separate from the stream's event types, and some of the names differ. The fix is to change the receiver's string to `session.status_idled` and check its other names against the webhook list.